**Q: What does `peer-send-message` mean on a message origin? TypeScript Agent SDK.**

It is a `subkind` of the `task-notification` origin, available with Claude Code v2.1.224 or later. It tells you two things. Another of your sessions sent the message with `send_message`, the server-side tool that cloud sessions use to message each other. Anthropic servers also verified that the sending and receiving sessions belong to the same private group of sessions.

When the servers didn't verify a `send_message` delivery in that way, the notification gets no subkind at all. The server-side `send_message` tool is also distinct from the cross-session `SendMessage` tool, which this subkind doesn't cover.